**Our C# logs show `[thinking]` followed by nothing since we adopted Fable 5.1. Did I break the parsing?**

Your parsing is probably fine. On Fable 5/5.1/5.2, Mythos 5/5.1/5.2, Opus 4.7+ and Sonnet 5+, the thinking display defaults to omitted, which means the thinking text in the response is empty. Readable text is something you opt in to on the request.

With the Anthropic C# SDK, set `Display` on the adaptive thinking config inside `MessageCreateParams`:

```csharp
Thinking = new ThinkingConfigAdaptive { Display = Display.Summarized },
```

That asks the Claude API for summarized thinking text, which you read from the `Thinking` property of each `ThinkingBlock` in `response.Content`. Every model in that list needs the same opt-in.